What should come back when an action has nothing to show? A developer wiring Claude Opus 5.6 to a ski resort's desktop lift-pass program is writing the reply for a typed surname, and he wonders whether to attach a picture, describe the screen, or list the keys pressed.

With the computer toolset (`computer_toolset_20260801`), the current form of computer use, the rule depends on the member tool, meaning the individual action named in the `tool_use` block. Just two members need an image in their `tool_result`: `screenshot` and `zoom`. For all the others, including `type` and `left_click`, the text `OK` suffices.

His handler therefore captures an image for those two names and returns `OK` otherwise. Every result, with or without an image, still echoes `"toolset_name": "computer"`.